On a list endpoint, does a field-selection path see one item or the entire page? In the Anthropic CLI (`ant`) the answer is one item at a time, so the path is written as if the response were a single object. The exception is `--format raw`, under which the path is evaluated on the full page. These paths use GJSON syntax and are passed through the global `--transform` flag:

```sh
ant beta:agents list --transform id --format json
```